Fifteen minutes of open Q&A and a full demo of a single launch were both promised to attendees of an Anthropic webinar set for November 19, 2026. The demo was to be live and to show how the one launch works end to end. Both items belonged to the announced format of "Claude Rearview Roadmap Review: November 2026".